`session.status_idle` and `session.status_terminated` hold the only exits from the loop that follows dynamic workflow runs (runs the agent starts for many-piece work) in Claude Managed Agents (beta). The idle exit is conditional: `stop_reason.type` must be `"end_turn"` and the set of open runs must be empty. The terminated exit checks nothing. In Python, where `open_runs` holds the IDs of unfinished runs:

```python
case "session.status_idle":
    if not open_runs and event.stop_reason.type == "end_turn":
        break
case "session.status_terminated":
    break
```